ICP MCP is the integration behind the Internet Computer listing on the Claude marketplace. It connects Claude to Internet Computer (ICP) applications and to Cloud Engines. The listing summarizes its use in one line: "Ask questions and perform actions across Internet Computer (ICP) apps using your Internet Identity." A user can therefore both request information from ICP apps and act in them, with Internet Identity as the identity in use.